**For an ordinary participant in the Zoom Windows Meeting SDK, I don't need a room ID to enter the breakout room they were assigned to, correct?**

Correct. A regular participant holds the Attendee role, exposed as the `IBOAttendee` interface, and its `JoinBo()` method takes no room ID. It joins the participant's assigned breakout room and returns a bool for success. If you want to display which room that is, `GetBoName()` returns the assigned room's name. With `attendee` as the `IBOAttendee*`:

```cpp
const zchar_t* roomName = attendee->GetBoName();
std::wcout << L"[BO] Your assigned room: " << roomName << std::endl;

bool success = attendee->JoinBo();
std::cout << "[BO] Join room: " << (success ? "OK" : "FAILED") << std::endl;
```